**Creating and changing Wrike items from Claude**

Making new Wrike items from Claude, or altering ones that already exist, calls for a particular group of four tools. For creation there are `create_task_item` and `create_project_folder_item`. For changes there are `update_items` and `add_attachments_to_item`, whose name refers to attaching things to an item. The Claude marketplace lists these tools under the Wrike plugin, which gives Claude access to a Wrike workspace.